**Can a late async result be delivered to the new thread?**

*Q: Scenario: an async tool kicks off a slow build job, the Claude message thread hits its compaction trigger, and I start a fresh thread from the summary. When the job finishes, I just post the result there?*

That won't work. A message thread started from a compaction summary can't accept the later results of an async tool call that is still running. The limit matters because a new thread is how threshold compaction (beta, the `compact_20260112` edit) proceeds on threads: they are append-only, and the API doesn't store the response holding the `compaction` block.

So if your Messages API agent uses async tools, check whether any call is still in flight before you send the create request built on the summary. Tool results already sent in the request that reached the trigger are covered by the summary.